**Where a 4 million tokens-per-minute request comes from**

Four million tokens per minute is what a company with 200 Claude Code users might ask for in its Claude Console (API) organization. The arithmetic is headcount times per-person allowance: 200 users at 20,000 tokens per minute each. That 20k figure falls in the 15k-20k range recommended for teams of 100-500 users. Events that put many people on Claude Code at once, like a live training session for a large group, can call for a larger per-person allowance. The product of the two numbers is the organization's total TPM (tokens per minute) request.